**Self-check quiz: the AWS KMS console and Claude CMEK**

Test what you know about preparing a customer-managed encryption key (CMEK), the AWS KMS key that your organization lets Anthropic use for Claude Platform or Claude Enterprise.

**Questions**

1. In the Create key wizard, opened from **Customer managed keys** with **Create key**, which four settings belong on the Configure key step?
2. The wizard lists IAM roles that could administer the key. How many do you select?
3. At **Edit key policy**, do you append the CMEK statements or do something else?
4. Is a new key mandatory?
5. One check of the key has run in Claude. What does CloudTrail gain?

**Answers**

1. Key type is Symmetric and Key usage is Encrypt and decrypt. Under Advanced options, Key material origin is KMS and Regionality is Single-Region key. The following step asks for an alias, for example `anthropic-cmek`.
2. None. The CMEK key policy already hands your AWS account full admin control. Key users and **Other AWS accounts** stay empty too, since the policy grants the access that is needed.
3. You click **Edit** and replace the whole policy with the CMEK key policy. After **Finish**, you open the key and copy its ARN for whoever adds it in Claude.
4. It is not. A key that already exists in AWS KMS can be used once its key policy is replaced. When that key already protects Claude data, the new policy needs a statement in addition to the standard three.
5. Four access-denied errors, which are expected and can be filtered out.